For NDA triage, Claude Cowork is more powerful when it can reach your systems directly, for example Google Drive, Microsoft 365 or, optionally, DocuSign. Permissions and access stay under your control. Each tool that Claude should use is linked separately during setup, so a team that wants both Google Drive and DocuSign adds two of these links, which are called connectors.